`ant beta:sessions:events send` is the `ant` CLI command for sending an event, such as a user message, to a Claude Managed Agents session. The `--session-id` flag takes the `id` that was returned when the session was created. The `--event` flag takes the event itself, which for a user message has the type `user.message` and a `content` list with a text block:

```bash
ant beta:sessions:events send \
  --session-id session_01JZCh78XvmxJjiXVy3oSi7K \
  --event '{type: user.message, content: [{type: text, text: "Summarize the benefits of type safety in one sentence."}]}'
```